**Bash approvals that outlive a Claude Code worktree**

A Bash command you approved permanently in one git worktree may run without a prompt in the main checkout and in the repository's other worktrees, even after the original worktree is gone. This happens because Claude Code stores the rule outside the worktree. Windows behaves differently, as do the other situations in which Claude Code doesn't use the repository root: there the approval remains with the worktree in which it was given. In the ordinary case, picking "Yes, and don't ask again" writes the rule to `.claude/settings.local.json` in the main checkout.